**Bug write-up: the paused compaction that never got a reply**

A Python chat service on `claude-opus-5-6` used threshold compaction (beta, `compact-2026-01-12`), where the Messages API summarizes older context into a `compaction` block at a token threshold. Its edit compacted at 100,000 input tokens and then paused so that recent turns could be reinserted:

```python
context_management={"edits": [{
    "type": "compact_20260112",
    "trigger": {"type": "input_tokens", "value": 100000},
    "pause_after_compaction": True,
}]}
```

**Defect.** The handler ran only when `stop_reason == "compaction"`. A blocked summary arrives with `stop_reason` set to `"refusal"`, so the handler was skipped and no follow-up request went out.

**Fix 1: detect by block.**

```python
compaction_block = next(
    (block for block in response.content if block.type == "compaction"), None
)
```

**Fix 2: rebuild only with a real summary.** The history is replaced when the block exists and `compaction_block.content is not None`. The new list is one `assistant` message holding nothing but the block, followed by `messages[-3:]` (the previous exchange and the current user message, with thinking blocks removed from the assistant turn).

**Fix 3: continue whenever a block was found.**

```python
if compaction_block is not None:
    response = client.beta.messages.create(
        betas=["compact-2026-01-12"],
        model="claude-opus-5-6",
        max_tokens=16000,
        messages=messages,
        context_management={"edits": [{"type": "compact_20260112"}]},
    )
```

With a summary, `messages` is the rebuilt list. Without one, it is the full history, untouched.

**Open item.** If the service adopts async tools, the rebuild must be skipped in two more cases: a tool call was still running at the block, or one of the three kept messages carries a `tool_result` for a call made before them. The handler then keeps the original list, appends the response and continues.